**`.claude-plugin/plugin.json` decides whether a folder is loaded**

`.claude-plugin/plugin.json` is the manifest of a plugin in `org-plugins/`, the organization plugins directory of Claude Desktop on 3P. Claude Desktop ignores a folder that lacks this file, with one exception: a folder whose top-level `SKILL.md` declares `agents` or `mcpServers` in its frontmatter. To distribute a single skill through the directory, place it under `skills/<name>/SKILL.md` in a plugin that has a `plugin.json`.